`max_retries` set to `0` on the initial Claude fast mode request makes the Anthropic Python SDK skip its automatic retries. A rate limit error then surfaces immediately, and the caller can fall back to standard speed.

```python
client.with_options(max_retries=0).messages.create(
    model="claude-opus-5-5",
    max_tokens=1024,
    speed="fast",
    messages=[{"role": "user", "content": "Hello"}],
)
```

The same setting disables retries for other transient errors, namely overloaded and internal server errors. Calling code has to resend the request after those.